**Briefing: Anthropic's guide to Claude Code session management**

On April 15, 2026, Anthropic published "Using Claude Code: session management and 1M context," written by Thariq Shihipar, a member of technical staff at Anthropic who works on Claude Code. The guide opened by announcing that Anthropic had released `/usage`, a slash command that helps people understand their Claude Code usage. The feature was informed by customer conversations, which repeatedly showed that users vary widely in how they manage sessions, especially since the update to 1 million context.

**The resource being managed.** Claude Code's context window holds one million tokens. That window is all the model can "see" at once as it produces its next response: the system prompt, the conversation to date, each tool call with its output, and every file read.

**The central idea.** Each time Claude finishes a request, the user stands at a branching point with five paths:

1. Continue with another message in the same session.
2. Rewind with `/rewind` or a double tap of Esc, which jumps back to any earlier message for a new prompt and drops the later messages from context.
3. Run `/clear` to begin a new session, usually with a distilled brief.
4. Compact, which summarizes the session and carries on from the summary.
5. Delegate to a subagent, an agent with its own clean context, and pull back only its result.

Continuing comes most naturally. The remaining four exist to help manage context.

**The rule of thumb.** Anthropic advises starting a new session for a new task. The larger window makes long jobs, such as building a full-stack app from scratch, more reliable, but context rot, a decline in performance as context grows, may still occur. Related work can be an exception: documenting a just-implemented feature in a new session would make Claude reread the files, which is slower and more expensive.